An empty `end_turn` response in the Claude Messages API has no content, is exactly 2–3 tokens long, and carries `stop_reason: "end_turn"`. It typically appears when Claude determines that the assistant turn is complete, especially after tool results. There are two common causes. One is placing text blocks directly after tool results. The other is sending Claude's completed response back with nothing added, which leaves Claude's decision that it is done unchanged.